# How to look for a UK holiday cottage with the Cottages plugin

The steps below follow what the Cottages listing in the Claude marketplace says the plugin offers.

1. **Add the plugin.** Open claude.com/marketplace/plugins/cottages and choose "Add to Claude." Cottages is an add-on for Claude whose job is discovering UK holiday cottages.

2. **Describe the stay in ordinary language.** The listing tells users to explain what they want in their own words. A request might read: "We want a cottage on the coast for a big family stay." A couple could instead ask for a romantic hideaway in the countryside. Both requests fall within the range that the listing claims, which runs "across coast and countryside, from romantic hideaways to big family stays."

3. **Read the results.** By the listing's account, the plugin shows what is available from a pool of more than 18,000 UK cottages, which it describes as quality-checked.

4. **Ask follow-up questions.** Users who need more information about a property, or who want to see other options, are invited to keep asking. The family in step 2 might follow with: "Show us some countryside options as well."

5. **Compare the favourites.** The listing says that users can set their preferred cottages against each other, and that it supplies clear pricing and verified reviews.

6. **Book.** Real availability, comparison and booking are all offered, in the listing's words, "in one easy place."